A teacher with a mixed-ability class asked an AI model to adapt one lesson into versions for students below, at and above proficiency level. Now he wants to check two things: how good the tiered versions are, and how the model handled asking for clarification. The GitHub repository anthropics/k12-teacher-skills covers both in its `evals` directory, in the folder `k12-lesson-differentiation/rubrics/`.

That folder scores outputs of the kind made by the `k12-lesson-differentiation` skill, which adapts an existing lesson into tiers while keeping core content consistent across them. It holds two rubrics. The file `differentiation.csv` contains the tiered differentiation criteria. The file `clarifying_question.csv` is a scorer for the model's clarification behavior. The teacher uses the first for his three versions and the second for the clarification question.